**The byte limit is saved, yet nothing is being shortened**

Jonas, an operations analyst, set a byte cap when he registered his company's collector with the Claude API. The response shows the number he chose, but he has found no sign that the cap does anything, and he suspects a bug.

The explanation is another setting on the same telemetry destination (beta), the object that represents his OpenTelemetry endpoint. `traces.content_mode` controls what exported spans contain, and it defaults to `metadata_only` on create. A destination in that mode keeps its `traces.max_content_bytes` value without applying it:

```json
"traces": {
  "content_mode": "metadata_only",
  "enabled": true,
  "endpoint_url": null,
  "max_content_bytes": 2048
}
```

The limit applies once `content_mode` is `content`. From then on, the API shortens longer prompts, responses, and tool inputs and outputs to the stored size, and Jonas doesn't need to enter the number again.